**User profiles on Microsoft Foundry deployments hosted on Anthropic**

Microsoft Foundry deployments hosted on Anthropic check the user profile ID on every Claude request. A user profile is the record, identified by a `uprof_` ID, that attributes traffic to one end customer. On these deployments the check depends on a link: the organization that holds your Foundry resource must be linked to the organization that created the user profile. Without that link, the request fails with a `400` error of type `invalid_request_error`.